A hand-kept spreadsheet of scores for a Claude-powered tabletop campaign generator has started to disagree with the raw eval logs, because someone forgot to paste in round three. The `/claude-api hillclimb` workflow, which reruns an eval after each change to an app, makes the spreadsheet unnecessary. Its `trajectory/scores.tsv` is an at-a-glance grid with one row per case and one column per round, and each cell holds that case's mean score on the primary metric.

The eval runner does not write this file. The report builder derives it from the `results.jsonl` files in which each round's per-case results are recorded, and the full and lite builders do so identically. Because the grid is derived from those records, it cannot drift away from them. The developer opens it to scan across a row and see how one case moved over the rounds.